**Q: I heard that Prosper Global staff began calling Claude a "thought partner" rather than a productivity tool. Is that right?**

That matches what Nayid Orozco, Prosper Global's AI Solutions and Delivery Manager, told Anthropic. Asked what was unexpected in the staff response, Orozco said the biggest surprise was how often people stopped describing Claude as a productivity tool and started calling it a thought partner. One advisor described Claude as a genuine thought partner rather than just a formatter after it worked through a full indicator framework, the set of metrics used to measure outcomes. That framework covered an impact statement, four outcomes, and fourteen outputs. Another person, Orozco said, reported that Claude asks them the right questions to get to a better answer.